**Q: I heard a Claude Code engineer used a timeline from Claude to prove a theory about slow product rollouts. True?**

The timeline existed, but the theory was disproved. As Kevin Martin recounts in the December 16, 2026 article "How the Claude Code team uses Artifacts," an engineer wanted to see where time goes when products are rolling out, and Claude built a timeline artifact to visualize it. Some bars ran much longer than others, which led the engineer to form a hypothesis. When they asked Claude to check it, the hypothesis turned out to be false. The artifact got one refresh during that check and no more, and the team lists it as an ephemeral (short-lived, unmaintained) artifact.